**Q: New to this. Is there a way to locate something on a web page just by describing it, using the browser tools in the Claude Messages API?**

Yes, that is the job of the browser toolset's `find` action. It takes a natural-language description and looks for elements on the page that match it. Descriptions such as "search bar" or "add to cart button" are the intended kind of input.

The action returns up to 20 matches, with element references. An element reference is a string such as `"ref_7"` that identifies an element on the page. Other browser actions accept it as their target: `form_input` and `file_upload` both take a reference produced by a prior `find` or `read_page` result.